**Q: We run Claude Desktop in a third-party deployment. A few people already have .mcpb and .dxt extensions on their machines, but they don't load. What do I turn on, and will everyone then be able to install more?**

Set `isDesktopExtensionEnabled` to `true` in the managed configuration of Claude Desktop on 3P (third-party deployments). The app labels it "Allow desktop extensions". It is a boolean, default `false`, available since version 1.2581.0, and it lets Claude Desktop load desktop extensions, meaning `.dxt` and `.mcpb` files.

When the key is unset, extensions are off in a third-party deployment and on otherwise, which explains what your users see. Turning it on in a third-party deployment loads only the extensions that are already installed. Users still cannot install new ones.